A sales vice president has learned that a competitor holds a patent close to his company's new valve. He argues for shipping on schedule anyway, since nobody on the team copied anything.

The fto-triage skill in Anthropic's ip-legal plugin (claude-for-legal repository), which takes a first look at potentially blocking patents, speaks to both halves of his position. It states that patent infringement is strict liability. It also states that willful infringement, which can follow from knowing about a patent and proceeding anyway, triples damages under 35 U.S.C. § 284.

Both statements appear in the disclaimer the skill places at the top of every output. Under that disclaimer, a registered patent attorney or agent evaluates before anyone relies on the triage for a product decision such as shipping the valve.